**The actor is a `user_actor`, so that person wrote the flagged prompt, correct? And why is the email null?**

I was about to name them as the author in our Safety Case notes.

**Answer:** Hold off on that. On Claude Platform, a `user_actor` in a message read from the Safety Cases API (beta, part of the Compliance API) appears when a personal key or a user's sign-in sent the message. It points to the account. It doesn't establish who wrote the prompt, and your own logs of message IDs are how you find that person.

The empty email is normal. If your organization has no parent organization, `email_address` is `null` every time. Other organizations can see `null` there too, so don't build on that field being filled.